**What does /privilege-log-review actually do once I run it, and what do I get back?**

In the litigation-legal plugin of Anthropic's claude-for-legal repository, the skill first has Claude load your review protocol and privilege log format from this file:

```
~/.claude/plugins/config/claude-for-legal/litigation-legal/CLAUDE.md
```

Claude then goes entry by entry and puts each one into one of three categories: obviously privileged, obviously not privileged, or needs attorney review. Flags come with reasons. What you get back is a reviewed log with those flags on it. An attorney still has to review every flag before production, and the skill puts it flatly: "This is first pass. Attorney reviews every flag. No exceptions."